**Timeline of one finding in Stage 6: Maintain**

In Anthropic's AI-native SDLC playbook (August 21, 2026), the sixth stage closes the loop. Traditional maintenance waits for someone to act, so an alert at 3 a.m. can be missed and a ticket can stay in the backlog until someone picks it up. Stage 6 lets a control-band breach, a ticket, a channel message or a schedule invoke Claude with no person in the invocation path. The sequence below follows the "closing the loop" play, which handles breaches.

**Beforehand.** The team has intent.md as the loop's structured output, Claude-accelerated PR reviews, hooks as an action boundary and a rollback path for CI/CD. A metrics store such as Prometheus or the CI system's API can be queried, and the repository is readable.

**The trigger fires.** It may be a scheduled workflow in GitHub or GitLab, a webhook from the existing monitoring stack, or a cron job inside the network.

**Claude runs.** The run is stateless, either a non-interactive step on a CI runner or an Agent SDK service in a sandboxed container. Claude diagnoses and acts only through gated routes.

**The diagnosis is written.** The agent produces intent.md in the Stage 1: Plan format. It sets out the anomaly with its evidence, proposes an outcome, names the affected systems and lists open questions. The finding then moves through the pipeline like any other work.

**A person triages.** The service owner or on-call engineer marks the finding fix now, schedule or dismiss, and routes product-facing findings to the product owner. Dismissals are used to tune the bands, which helps cut noise. People review this work without having had to start it.

**The fix ships.** An eval for the incident is added so that such issues are protected against from then on.